A creative director at a small agency has three rough directions for a bicycle brand's spring campaign and cannot settle on one. Generating pictures is only part of his problem. He needs help thinking through the choices, and then a way to get the chosen direction made.

Higgsfield Supercomputer addresses both needs, according to Higgsfield AI's listing on the Claude Marketplace. Higgsfield is an AI creative production platform for marketing teams, agencies, and filmmakers, and Higgsfield Supercomputer is powered by Claude. The listing gives it two roles: it "helps you work through creative decisions and put your ideas into production." The director would use it first to work through the decision among his three directions, and afterward to move the selected idea into production.